Omar, a freelancer connecting a language school's web form to Zoom, submits a request and gets back code 300 with "Validation Failed." The `errors` array lists fields marked only "Invalid field.", and he is unsure where to begin.

For field validation errors, the common-errors reference in the partner-built Zoom plugin for Claude advises three checks. The first is to compare each field's format with the API documentation. The second is to verify that the required fields are present in the request. The third is to make sure data types match, number versus string.

Because every entry in `errors` has a `field` name, Omar knows which values Zoom rejected. He takes them one at a time, looks up the documented format, confirms nothing required is missing, and checks whether his form code sent text where a number belongs.